**Writing our setup checklist for Claude Sonnet 5.5. Is there a step where we sign up for preserved thinking?**

Leave that step out, because there is nothing to opt into. Preserved thinking determines which thinking blocks from earlier turns the model can use when your code sends them back. For a model that has it, the feature is always on in the Messages API and always on in Managed Agents.

What your checklist does need is a model check, since only select models have preserved thinking. Claude Sonnet 5.5 is one of them. Add one coding rule too: send assistant turns back exactly as the API returned them.